Somebody on a hotel-housekeeping app lowered a number in a smoke test, hoping to fetch fewer agents. The test still returned every agent in the list. The number belonged to `--limit`.

In the Anthropic CLI (`ant`), list endpoints paginate automatically: the CLI keeps requesting pages on its own. `--limit` sets only the server page size, meaning how many results come back per page, so it does not end the listing. The global flag that caps the total number of results is `--max-items`:

```sh
ant beta:agents list --max-items 10 --format jsonl
```

This Claude API listing stops at ten agents. When trying the command by hand, keep an explicit format such as `--format json`. At a terminal with no `--format`, a list opens the interactive `explore` view, and `explore` ignores `--max-items` on lists.